**Delegation in Claude Managed Agents seems to have two routes, threads and workflow runs. How do I cover both with my Haiku reader?**

Configure the two routes separately. The lead's `multiagent_20261001` block (beta) has a `subagents` part for threads and a `workflows` part for runs. Name the cheap worker in both `predefined_agents` lists and set `inline_agents` to disabled in both, so reading goes to the cheaper worker whichever route the lead takes. In Python, with `worker` being an agent already created on `claude-haiku-5-5`:

```python
multiagent={"type": "multiagent_20261001",
            "subagents": {"type": "enabled",
                          "predefined_agents": [worker.id, {"type": "self"}],
                          "inline_agents": {"type": "disabled"}},
            "workflows": {"type": "enabled",
                          "predefined_agents": [worker.id],
                          "inline_agents": {"type": "disabled"}}}
```

The worker runs on its own model, and its tokens are billed at that model's rates.